**Short replies don't justify a small limit if a summary may be written**

An agent whose replies run a few sentences might seem safe with a low output cap. On Claude Opus 5.6 with compaction (beta), that cap can truncate the model's long summary or leave it missing. Any request able to compact needs 16,000 or more, and 64,000 or more when effort is `xhigh` or `max`. The Messages API field to raise is `max_tokens`, shown here without the compaction settings:

```json
{
  "model": "claude-opus-5-6",
  "max_tokens": 16000,
  "messages": [{ "role": "user", "content": "..." }]
}
```